**Organization environments and the "Cloud sessions" setting**

Organization environments in Claude Code on the web began opening as a read-only summary from the Code tab on Team and Enterprise plans with Claude Code 2.1.277 (September 18, 2026). Editing was placed under Admin settings → Cloud environments. The release also relabeled the admin Claude Code setting "Web" as "Cloud sessions" and removed the redundant read-only Mobile row beneath it.